# Lab: build a step function that prints a status line

In this lab, a Python SDK function sends one Messages API request to Claude Opus 5.5 and prints its progress updates, the brief notes that Claude writes between tool calls. The display setting is in beta, so the function sends the beta on every call.

```python
client = anthropic.Anthropic()

tools = [
    {
        "name": "read_file",
        "description": "Read a file in the repository.",
        "input_schema": {
            "type": "object",
            "properties": {"path": {"type": "string"}},
            "required": ["path"],
        },
    }
]

def step(messages):
    response = client.beta.messages.create(
        model="claude-opus-5-5",
        max_tokens=16000,
        thinking={"type": "adaptive", "display": "updates"},
        betas=["thinking-display-updates-2026-08-18"],
        system="Before each tool call, say what you found and what comes next.",
        tools=tools,
        messages=messages,
    )
    for block in response.content:
        match block.type:
            case "thinking" if block.thinking:
                print(f"Update: {block.thinking}")
            case "tool_use":
                print(f"Tool call: {block.name}")
            case "text":
                print(block.text)
    return response
```

**Run it.** Start `messages` with a user message, such as a question about why the nightly export writes an empty file, and call `step`.

**Read the output.** The first case prints `block.thinking` for any thinking block that has text, the second prints the tool's name, and the third prints `block.text`. The system prompt asks for a note before each call, yet a `Tool call:` line with no `Update:` above it is not a fault. Claude Opus 5.5 can skip an update, or it can write a short remark as a text block, which the third case catches.

**Continue the task.** Run the requested tool. Add Claude's whole response to `messages` as the assistant message, thinking blocks included, then add a user message with the `tool_result`, and call `step` again.